**Update RBAC Group with curl**

Update RBAC Group, the Claude API endpoint that changes an RBAC Group's name, can be called with curl. This command renames the group whose ID is stored in `$RBAC_GROUP_ID` to "Engineering":

```bash
curl https://api.anthropic.com/v1/organizations/rbac_groups/$RBAC_GROUP_ID \
    -H 'Content-Type: application/json' \
    -H 'anthropic-version: 2026-10-21' \
    -H "Authorization: Bearer $ANTHROPIC_API_KEY" \
    -d '{
          "name": "Engineering"
        }'
```

The call is available to Claude Enterprise organizations only. It cannot change a group provisioned by an identity provider (source type `"scim"`).